Setting up a new analyst's laptop at a fisheries-data nonprofit takes a day of following a wiki: install packages, run the test suite, sort the catch logs, run the summary script. A developer wonders whether one Claude integration could take over all of it. The Claude API's bash tool (`bash_20250124`) fits, since each step is a shell command that Claude can request and the nonprofit's application can run.

The wiki's steps match the tool's typical uses. Environment setup covers installing packages and configuring environments. Development workflows cover build commands, tests and development tools. System automation covers running scripts, managing files and automating tasks. Data processing covers processing files, running analysis scripts and managing datasets. One entry in the request's `tools` list, `{"type": "bash_20250124", "name": "bash"}`, serves all four, with the application executing every command in its own persistent session.